**Questions and answers on Anthropic's DeepResearch Bench II results**

*Did Anthropic run the whole benchmark?*
No. The benchmark, published by Li et al. in 2026, holds 132 research tasks in 22 domains, each checked against expert-derived binary rubrics. Anthropic sampled 50 of them, split evenly between English and Chinese. Each model and effort setting ran 3 times, with a single attempt per task, through the Claude Messages API with adaptive thinking.

*Can the scores be placed on the benchmark's leaderboard?*
They are not comparable with it. The judge was Claude Opus 4.6, not the one the original benchmark uses, and a judge from Anthropic may prefer the house style.

*How much did effort matter for Claude Fable 5.1?*
Across the 44 tasks answered by every setting and fully graded, `high` effort beat `low` by 2.3 points (95% interval 1.3 to 3.3). Scores rose from 60.2% to 62.1% to 62.5% across `low`, `medium` and `high`, while cost per task rose from $3.85 to $4.77 to $6.10.

*Why do two scores exist for the same model?*
One averages the 44 commonly answered tasks. The other covers all 50 and gives a refused or stopped attempt a score of 0. On the second basis, Claude Fable 5.1 scored 54.7% at `low`, 56.6% at `medium` and 57.0% at `high`. Claude Opus 5.5 at `medium` scored 54.6%, and Claude Sonnet 5.5 at `high` scored 56.8%. The measurable lead that Opus 5.5 and Fable 5.1 at `high` held over Sonnet 5.5 on the 44 tasks is gone on the 50.